**Q: Monte Carlo plugin for Claude: which tools for finding tables and their queries?**

Four entries in the Monte Carlo MCP server's tool list cover this: search, getTable, getQueriesForTable and getQueryData. The server is the integration, listed in the Claude marketplace under "Data & AI observability", that gives Claude direct access to your Monte Carlo platform. Judging by the names, search is the general lookup tool, getTable retrieves a table, getQueriesForTable returns the queries associated with a table, and getQueryData retrieves data about a query. Note that the lookup tool is called simply search, while the other three begin with get.